**Quick feature comparison of the `mcp-client` betas, please. What does each date buy me?**

Each of these beta headers enables a different version of the MCP connector, which lets Claude's Messages API call tools on remote MCP servers. Two capabilities separate them:

| Header | Pinned tool lists | Images from tools |
| --- | --- | --- |
| `mcp-client-2025-11-20` | No | No |
| `mcp-client-2026-09-15` | Yes | No |
| `mcp-client-2026-11-21` | Yes | Yes, apart from images the API leaves out |

A pinned tool list keeps a server's tool changes from affecting a running conversation. Image support returns things like charts and screenshots from tools; connect only trusted servers, because an image can carry text meant to steer Claude. Send a single MCP header, one your platform accepts.